**If our KMS provider goes down, will Anthropic's key webhook tell us?**

You can't count on it. The encryption key events in Claude API organization webhooks (beta) are started by refusals, and an outage isn't a refusal. When your key management service (KMS) has an outage or times out, you might miss both `external_key.failed` and `external_key.recovered`.

A related gap appears when keys at several organizations begin failing at about the same time. The cause might then be Anthropic or a cloud provider, so you might miss both events and also the emails that usually accompany them. Alerts on Messages API errors add coverage: `cmek_key_unreachable` means that Anthropic can't reach your KMS.